The owner of a small handbag label writes every image prompt from scratch and keeps forgetting something, whether the lighting, the buckle color or the hands. She wants a checklist she can fill in.

The QuickDesign skill in the `quickdesign` plugin of anthropics/claude-plugins-community offers a compact prompt skeleton for Nano Banana 2, in which `@Image1`, `@Image2` and `@Image3` label the reference images in submission order:

```
Compose a single photo-realistic <aspect-ratio> frame using <N> reference images.
@Image1 is the subject — keep <face / hair / outfit identifying details> identical to the reference.
@Image2 (and @Image3 if supplied) is the product — render the held / worn item to match
@Image2 EXACTLY: <key textures / colors / stitching / brand text>. Do not invent details.
Scene: <setting>. Pose: <one-sentence action>. Lighting: <natural / studio / etc.>.
ANATOMY GUARD: exactly five fingers per hand, no extra digits, two normal feet,
hands and wrists clearly connected to forearms.
```

It pins the subject, demands an exact product match, sets scene, pose and lighting, and closes with the anatomy clause. One caution from the same skill applies: for UGC (user-generated-content style) work, it defaults to edit-style prompts, because a "Compose" opening regenerates the person.